**Worked example: triaging one request with the Risotto plugin for Claude**

The Risotto plugin's listing in the Claude marketplace says that users can resolve, escalate and comment on requests without leaving their client, so that Risotto becomes a native part of how agents triage requests and act on them. The walk-through below shows one possible way to match the plugin's tools to that work. The order is illustrative, not prescribed.

1. **See what is waiting.** `list_tickets` covers browsing tickets, and `get_ticket` fetches the one to be handled.
2. **Read the discussion.** Comments on the ticket come from `list_ticket_comments`.
3. **Check who is involved.** `find_users` and `get_user_profile` look up people, while `list_departments` looks up departments.
4. **Look for an existing answer.** `search_knowledge` searches the knowledge base.
5. **Reply.** `add_comment` posts a comment on the ticket, and `update_ticket` is available if the ticket itself needs changing.
6. **Close or hand off.** A request that has been settled goes to `resolve_ticket`. One that needs to go further goes to `escalate_ticket`.

If the work uncovers a separate problem, `create_ticket` opens a new ticket for it.

Several of these steps change things in Risotto rather than only reading from it. On that point, the listing states that the plugin comes with scoped permissions and full audit logging built in.